**Question: Which Claude model IDs does refusals and fallback support cover? I figured it was only the Opus line.**

Support extends well past Opus. On Claude Platform, refusals (responses where a safety classifier declined the request) and fallback (retrying on another model) cover twelve models:

- **Fable:** `claude-fable-5-2`, `claude-fable-5-1`, `claude-fable-5`
- **Mythos:** `claude-mythos-5-2`, `claude-mythos-5-1`, `claude-mythos-5`
- **Opus:** `claude-opus-5-6`, `claude-opus-5-5`, `claude-opus-5`
- **Sonnet:** `claude-sonnet-5-6`, `claude-sonnet-5-5`
- **Haiku:** `claude-haiku-5-5`

If your app calls any of these, check whether `stop_reason` is `"refusal"` before reading the content. Being on this list is separate from being a valid backup for server-side fallback: that beta feature lets you name only permitted models.